**A feature where the Verified label matters for listed servers only**

Being listed in Anthropic's directory does not by itself unlock every MCP App feature in Claude. One of them requires that a directory connector's listing be Verified, while a server added by URL as a custom connector can use the same feature without any listing at all. In both cases it works only where available. The feature is entry points for an MCP App.